The Mercury plugin for Claude, which connects a user's Mercury account to Claude, lists two money-movement tools: requestSendMoney and requestTransferMoney. They set up payments and transfers for approval in Mercury. Three more tools in the plugin's list concern approval requests: listSendMoneyApprovalRequests, listTransferMoneyApprovalRequests and getTransferMoneyApprovalRequest. The plugin's marketplace listing asks users to review AI outputs before taking action.